The fto-triage skill in the ip-legal plugin of Anthropic's claude-for-legal repository describes a formal freedom-to-operate (FTO) opinion as a professional legal judgment, usually by registered patent counsel. According to the skill, such an opinion rests on a comprehensive search, full claim construction, and an element-by-element infringement analysis against each claim of each relevant patent. Its own triage falls short of that, so a "no obvious blocking patents" result means only that the triage didn't find one, not that the product is clear.